Two limits matter before a large prompt goes to Claude: the model's context window and the rate limits of your usage tier. Knowing the prompt's token count in advance lets you plan around both, for instance by shortening a prompt that would not fit. The tool that supplies this advance estimate is token counting, available in the Python SDK through `client.messages.count_tokens`.